**Moving a budgeted agent off the Messages API**

A team that paces its own Messages API loop with a token countdown may consider moving the work to Claude Code, Cowork or Claude Managed Agents. The countdown does not come along: none of those three products supports task budgets, the beta feature set through `output_config.task_budget` with the `task-budgets-2026-03-13` header. For Claude Managed Agents a different control exists for limiting spend, and it is called session budgets.